"Clear to proceed," "Proceed with changes below" and "Hold — escalation pending" are the three possible Go / No-go outcomes in a default termination memo. That call follows the work-product header, a bottom line, high-risk flags with escalation, jurisdiction requirements, severance and release, and documentation, and a term-day checklist comes after it. This template is the fallback in `/termination-review`, a skill of Anthropic's employment-legal plugin, used only when the plugin config references no seed termination memos whose format Claude can match.